**Cache hits lost to a home-made countdown**

A contract-comparison agent on Claude Opus 5.6 subtracts its token use after each tool call and sends the smaller figure with the next request. Since that change, prompt cache hits have dropped.

The subtraction is the cause. With task budgets (beta on the Claude Messages API, header `task-budgets-2026-03-13`), the server injects its own countdown marker on each request, and that marker does not match across requests for prompt caching. When the client also decrements `task_budget.remaining` on every follow-up, the changed value invalidates any cache prefix containing it.

To preserve caching, set the budget once on the initial request, don't mutate it client-side, and let the model self-regulate against the server's countdown. A loop that resends its full uncompacted history should omit `remaining`. That field carries the budget over when your code compacts or rewrites history, and it should be updated only then.